Embedding models, Voyage AI's included, depend on powerful neural networks that capture semantic context and compress it, much as generative models do. Their output is an embedding, a numerical representation of text for measuring semantic similarity. The quality of Voyage AI's embeddings is credited to its team of AI researchers, who optimize every component of the embedding process. Those components include optimizer selection, loss functions, data collection and model architecture.